The scaffold in a Claude API eval is the layer around the model, including its tools, step budget, retry policy and templates. A missing tool, a tight step budget, a retry policy that gives up early or a template that drops context each looks like a capability gap from outside. Attributing a result to the right layer is done, where practical, by varying the scaffold while the model stays fixed, or the reverse.